An auction house runs Claude in several workspaces: lot descriptions, bidder questions and catalog translation. Its developer keeps a hand-edited spreadsheet of which workspace uses which bucket, and nobody trusts it when a bucket fails.

The Admin API holds the mapping. A customer-owned storage event from organization webhooks (beta, Claude API), such as `external_storage.failed`, names the bucket in `data.id` but doesn't say which workspaces use it. To find them:

1. List your workspaces with `include_default=true`, sending the `anthropic-beta: efs-2026-10-01` header.
2. In each workspace, look at the `external_storage_id` fields under `inference_data_privacy`.
3. Treat a workspace as affected when one of those fields holds the bucket's ID.

If the event carried `estrg_01SDCCSbTxrXDpWc1phhtcfK`, the handler keeps every workspace where that string appears in such a field. Running this lookup after each failure replaces the spreadsheet.